Viktor builds desktop software on Windows and leaves hour-long test runs going in Claude Code background sessions. His worry was that an update or a restart of the session's process would wipe out a run partway through.

Claude Code 2.1.196 improved background session reliability on this point. Long-running commands and workflows now survive the session's process being stopped, restarted or updated. Windows is included: background shells there are handed off instead of being killed, which covers Viktor's machine.

A second improvement in the same release concerns background agents. When a daemon restart kills a worker, that worker is automatically resumed from where it left off. The resume happens the next time the agents view opens, so after a daemon restart Viktor opens that view to get his interrupted workers going again:

```bash
claude agents
```